**My agent fires requests back to back. Is the 1-hour prompt cache worth paying for anyway?**

Probably not. Prompt caching on the Claude API offers a 5-minute and a 1-hour duration, and the 1-hour one has a higher write price. Anthropic ran a 20-issue triage job on Claude Sonnet 5.5 at `high` effort, three runs per setting. With no pauses between turns, the 5-minute setting cost 19% less than the 1-hour setting on average, and individual runs ranged from 3% to 32% less. The write price difference alone predicts about 20%, so the average lands where expected. With a 2-minute pause before every turn, the 5-minute setting was cheaper by 21% to 24% in every run.